Shadow mode is the starting state of Anthropic's On-Call Kit (anthropics/oncall-kit) after installation. Claude posts its diagnoses to a separate review channel while humans handle incidents exactly as before, which lets the team grade Claude without depending on it. The kit graduates from shadow when it clears the accuracy bar in `eval/replay.md`, not after a fixed number of weeks.